Customizing a Claude API client in Go happens at construction time, through arguments to `anthropic.NewClient`. One kind of argument sets a header. Another supplies an explicit API key, which is appropriate only when one specific key has to be injected. These are `option.WithHeader` and `option.WithAPIKey`, and neither lives in the SDK's main package: they need a second import, `"github.com/anthropics/anthropic-sdk-go/v2/option"`.

```go
client := anthropic.NewClient(
    option.WithAPIKey("your-api-key"),
)
```